**`import()` in a workflow script**

`import()` is not allowed in a Claude Code dynamic workflow script: a script containing it fails before the run starts, because the runtime does no module loading and the body is plain JavaScript. The script also has no direct access to the filesystem or a shell. Its job is to coordinate agents, and the agents do the reading, writing, and command running. Here the script gets a file list by asking an agent:

```javascript
const found = await agent('List every .ts file under src/routes/.', {
  schema: { type: 'object', required: ['files'], properties: { files: { type: 'array', items: { type: 'string' } } } },
})
```

Work that needs a library goes into an agent's task in the same way.